**Decision guide: can your company offer Enterprise Frontier Safeguards on Amazon Bedrock?**

With Enterprise Frontier Safeguards (EFS), retained prompts and responses sit in customer-controlled storage. Work through these questions before applying to offer it as a platform.

**Do you serve Claude to your own customers through Amazon Bedrock?** If so, you are a platform in the EFS sense, and your customers are "end customers." You can offer them EFS on the models that it covers.

**Does the traffic include protected health information (PHI)?** EFS must not be used for it. A Business Associate Agreement (BAA) with your cloud provider does not change this.

**Does your company have a BAA with Anthropic?** Then EFS is not currently available for your organization on Amazon Bedrock.

**Which AWS account will carry the traffic?** Rule out any account that has EFS for your own traffic, and any account with zero data retention. Platform setup turns off EFS and Enterprise Data Controls on the account, and doing so could end zero data retention as well.

**Are the prerequisites in place?** You need all five:

- An AWS account for your end customers' traffic.
- An AWS role with `sts:GetWebIdentityToken` and `sts:TagGetWebIdentityToken` among its permissions.
- AWS CLI version 2.42.0 or newer.
- An Anthropic organization, with the `ant` CLI signed in as an Organization Admin.
- Permission to apply as a platform, from both your Anthropic account team and your AWS account team.

If every answer clears, begin by turning on outbound identity federation in the chosen account, so that AWS can confirm your ownership of it to Anthropic:

```bash
aws iam enable-outbound-web-identity-federation
```